**Q: I'm planning to verify my new Claude account with a temporary travel SIM and swap in my regular number later through settings. Any problem with that?**

The swap isn't possible. Once a phone number has been verified for a Claude account, there isn't a way to change the number associated with that account. Anthropic's advice is to verify with a phone number you'll have access to long-term, and a short-lived travel SIM doesn't fit that description. Use your regular number from the start, as long as it comes from one of Claude's supported locations and can receive the verification code by text message.